A backend engineer reviewing a teammate's session sees a call refused even though the account's email was typed in capitals, and another refused where the address was percent-encoded. He asks how the check decides.

Claude Code's privacy mod, a plugin that keeps the user's address from going out as a client's identity, works through a `tool.check` hook that reads each tool call. The address counts in any letter case or percent-encoded, so neither variation slips past. The test for the account's address is two word matches over the whole text: one for the address, and one for a word that declares who is calling, such as `User-Agent` or `mailto=`. There is no parser, on purpose, because that keeps the test simple. The cost is that a call which merely mentions both can be refused too.